`client.Beta.Agents.Versions.ListAutoPaging` lists all versions of a Claude Managed Agents agent in the Go SDK (beta namespace). It accepts a context, the agent ID and `anthropic.BetaAgentVersionListParams{}`, and it returns an iterator. `iter.Next()` drives the loop, `iter.Current()` supplies the version at each step, and `iter.Err()` is checked once the loop has finished.

```go
iter := client.Beta.Agents.Versions.ListAutoPaging(ctx, agent.ID, anthropic.BetaAgentVersionListParams{})
for iter.Next() {
    version := iter.Current()
    fmt.Printf("Version %d\n", version.Version)
}
if err := iter.Err(); err != nil {
    panic(err)
}
```